Shell history turns out to be useful at a bicycle repair booking tool. The developer needs to cut Anthropic's access to a retired Amazon S3 bucket, formerly customer-owned storage for Enterprise Frontier Safeguards (EFS, in beta on Claude Platform), and the old CloudFormation deploy command holds the name to look for.

That name is `anthropic-storage-<RoleDigest>`, or `anthropic-storage-<organization ID>` for a setup with fixed role names. Once the storage destination's delete has finished, or the Anthropic account team has said to go ahead, deleting this stack removes Anthropic's access. The bucket and its key are kept.

The developer can't undo this alone. Deploying the template again doesn't restore Anthropic's access, so anyone who later wants to select the bucket for a workspace contacts the Anthropic account team first.